The night before a session, a workshop assistant wants a quick check that the Agent Battle Minecraft bot really gathers and crafts, beyond simply starting up.

The bot server in anthropics/cwc-workshops has an acceptance test for this. It starts the server and the bot, waits 30 seconds for world generation and bot spawn, and confirms that the inventory is empty. It then mines oak logs with a maximum of 3, expecting three `oak_log`, and crafts planks, expecting `oak_planks` in the inventory. During mining, http://localhost:3007 shows the bot walking to a tree and punching it.

```bash
./bot/server.sh &
node bot/bot.js &
sleep 30   # wait for world gen + bot spawn

curl -s :8088/state | jq .inventory      # → []
curl -s -XPOST :8088/action -H 'content-type: application/json' \
  -d '{"name":"mine_block","args":{"name":"oak_log","max":3}}'
curl -s :8088/state | jq .inventory      # → oak_log x3
curl -s -XPOST :8088/action -H 'content-type: application/json' \
  -d '{"name":"craft_item","args":{"name":"oak_planks"}}'
curl -s :8088/state | jq .inventory      # → oak_planks present
```